The Breaking Changes Checklist in the Zoom plugin's SDK Upgrade Guide applies when moving to a new major version of a Zoom SDK. It asks six questions: whether the initialization flow changed, whether the authentication method changed, whether event names or signatures changed, whether required permissions changed, whether the minimum platform version changed, and whether new headers such as COOP/COEP are now required. The guide is part of the partner-built Zoom plugin in Anthropic's knowledge-work-plugins repository.